When an agent built on the Messages API is moved to Claude in Amazon Bedrock, some of its pieces may not carry over. General tool use works on the `bedrock-mantle` endpoint, yet three features grouped as agent infrastructure do not. A design that relies on programmatic tool calling, on the MCP connector, or on Agent Skills will find each of them unavailable on `bedrock-mantle`.